**Restating with a `role: "system"` message after compaction**

A `role: "system"` message can restate an instruction, effort level or tool change after compaction on the Claude API (beta, `compact-2026-09-04`, on preserved-thinking models such as claude-haiku-5-5). The next request's `messages` run in this order:

1. The compaction block.
2. The kept turns (turns following the block), if any.
3. Your new `user` message.
4. The `role: "system"` message with the change.

On later requests, leave these entries as they are and add new turns after the system message.